`directory_sync_enabled` provides a sample Match in the Compliance API's daily Security posture check, which compares stored attestation activities with endpoint results. The stored activity is `attested` with `accepted_risk`, created at `2026-10-20T15:04:00.220114Z`. For the same control, the response has `status` `failed_check_accepted_risk`, `state` `in_force`, and an `attested_at` equal to that time. The times agree, the attestation is in force, and the status pairs with the stored value, so the control fits decision-table row 1 and needs no action.